**Q: Our product team wants their app back online the minute the self-hosted Claude Managed Agents servers respond after the database restore. Can I say yes?**

Not yet. Your own workers and the applications that call the server are stopped before the restore, and they return at different points. Workers restart once you've set workspace retention (`CMA_SANDBOX_WORKSPACE_KEEP` or `dispatcher.retentionDays`) to `0`. Applications wait longer: after sandboxes start, open a session with an agent that isn't paused, and restart the applications only if that session can run a command.

If Argo CD or a similar tool manages the deployment, it can undo your changes and restart what you stopped. Disable its automated sync first, and re-enable it only when everything runs again and the tool's source matches what you deployed.